Shortcut is a plugin in the Claude marketplace, listed at claude.com/marketplace/plugins/shortcut under the line "Manage Stories, Epics, Docs, and Workflows in Shortcut." It connects Claude to a Shortcut workspace so that a user can handle stories, epics, iterations, docs and workflows by writing requests in natural language. Stories, epics and iterations are the units of work and planning that a team keeps in Shortcut.